A Claude Pro, Max, or Ultra subscriber who works past the plan's included limits on pay-as-you-go pricing will find extra charges on the bill, apart from the subscription fee. That extra use is priced at standard API rates, and Anthropic can change prices and plans at its discretion. These separate charges are for usage credits.